An operations engineer at a bike-share company wants a quick script that shows whether the hourly rebalancing agent has been starting properly, plus a second view with only the bad hours.

The agent runs through a scheduled deployment in Claude Managed Agents (beta), which starts sessions on a cron schedule and logs each attempt as a deployment run. The Python SDK iterates over a deployment's runs, printing the session ID for a success and the error type for a failure:

```python
for run in client.beta.deployment_runs.list(
    deployment_id=deployment.id,
):
    print(run.created_at, run.session_id or run.error.type)
```

For the second view there is no need to filter client-side. Adding `has_error=True` returns only failed runs, each with an error type and message:

```python
for run in client.beta.deployment_runs.list(
    deployment_id=deployment.id,
    has_error=True,
):
    print(run.created_at, run.error.type, run.error.message)
```